An online bookstore already has a helper that tidies email addresses: it calls the language's lowercase function, strips dots, and cuts off everything after a plus sign. The developer plans to reuse it when deciding whether a shopper who logged in with a Claude account already has a bookstore account.

That helper breaks the comparison rules of Sign in with Claude (beta). Compare each stored address with the `email` claim of the ID token, the signed JWT describing the user, in two steps:

1. In both addresses, lowercase the letters A to Z and nothing else. Avoid built-in case functions, since they might alter other letters too.
2. Require the complete addresses to be identical, keeping dots and anything after a `+`.

When the two differ, that bookstore account doesn't have the shopper's address, and the code must leave it unchanged.